**Telling teachers a plan was made without the graph**

A teacher plan with a footer opening "Generated without the Learning Commons KG." was drafted from Claude's best knowledge because the Learning Commons Knowledge Graph connector was absent. The rest of the footer varies by subject. In science it lists PE (Performance Expectation) grounding, OpenSciEd alignment, and progression as reflecting general best practice. In ELA the items named are standard text, prerequisite grounding, and learning components. Both the decision to carry on without the connector and the footer wording are prescribed by the `k12-lesson-differentiation` skill in anthropics/k12-teacher-skills.